A tabletop RPG encounter builder routes quick jobs to small models and big jobs to large ones. Its developer wants to know which models in the router can be told where to run.

The Claude API parameter for that is `inference_geo`, and it requires a Claude 4.6 or later model. The supported models are:

- Opus: `claude-opus-4-6`, `claude-opus-4-7`, `claude-opus-4-8`, `claude-opus-5`, `claude-opus-5-5`, `claude-opus-5-6`
- Sonnet: `claude-sonnet-4-6`, `claude-sonnet-5`, `claude-sonnet-5-5`, `claude-sonnet-5-6`
- Haiku: `claude-haiku-5-5`
- Fable: `claude-fable-5`, `claude-fable-5-1`, `claude-fable-5-2`
- Mythos: `claude-mythos-preview`, `claude-mythos-5`, `claude-mythos-5-1`, `claude-mythos-5-2`

Only one Haiku model, `claude-haiku-5-5`, is on the list. The router should attach `inference_geo` (`"global"` or `"us"`) only when the chosen model is one of these, because a request that sends the parameter to an earlier model returns a 400 error.